**When bubblewrap cannot start the sandbox on Ubuntu**

On Ubuntu, an AppArmor restriction on user namespaces can stop bubblewrap from starting the Claude Code sandbox. A Linux user who hits this has been told the cause, along with the way to lift the restriction, since version 2.1.310 was released on October 23, 2026. The explanation appears in two places: the sandbox warning at startup and the `/sandbox` command.